A bookkeeping assistant has a Go backend, a TypeScript admin panel, and an on-call engineer who prefers the terminal. All three need the details behind a notice that Anthropic restricted a user, and the notice holds only IDs.

For user profile events from organization webhooks (beta on the Claude API), the details come from retrieving the profile with `GET /v1/user_profiles/{id}`, using the event's `data.id`.

| SDK | Call |
| --- | --- |
| Python, Ruby | `client.user_profiles.retrieve()` |
| TypeScript | `client.userProfiles.retrieve()` |
| Go | `client.UserProfiles.Get()` |
| Java | `client.userProfiles().retrieve()` |
| C# | `client.UserProfiles.Retrieve()` |
| PHP | `$client->userProfiles->retrieve()` |
| Rust | `client.user_profiles().retrieve()` |
| CLI | `ant user-profiles retrieve` |

Go uses `Get`, where the others use a form of `retrieve`. The profile's `enforcement_actions` list shows its open actions, and a `404` means the profile was deleted. Delivery of these events isn't live, so Anthropic doesn't send them.